**Q: We left auto-update on and deployed Claude Desktop with our Claude for Government profile to new laptops. Nobody has signed in yet, and they're still on the version we installed. I thought the app updated itself regardless?**

It doesn't in this state. Where automatic updates stay on, Claude Desktop 18.35363.0 or later doesn't check for updates on a device that has your agency's configuration profile until the user has signed in to Claude for Government. Laptops that nobody has signed in on keep their installed version.

To update a device before that first sign-in, deploy the new version yourself. This concerns macOS and Windows, where Claude Desktop installs its own updates by default; on Linux the app doesn't download or install its own updates.